**As a manager I spend a lot of time lining up work between teams. Does Anthropic's 2026 Agentic Coding Trends Report say AI changes that?**

It does. The report says tasks that once required weeks of cross-team coordination can become focused working sessions. It ties this to an expansion in what individual engineers can do: with AI filling knowledge gaps and humans providing oversight and direction, engineers can work across frontend, backend, databases and infrastructure. According to Anthropic, this capability expansion also enables tighter feedback loops and faster learning. The wording is "can become," which describes a possibility rather than a result for every task.